**`CLAUDE_CODE_AUTO_MODE_SERVER` on PR Steward runners**

`CLAUDE_CODE_AUTO_MODE_SERVER` is a Claude Code variable that self-hosted runners may have set to `0`, and it is a temporary setting. If the runners that run PR Steward, the feature that pushes fixes to pull requests, have it at `0`, do two things in order. First, make sure that any proxy or gateway passes auto mode's server review through. Then remove the variable from the runners.